Accepting the Enterprise Frontier Safeguards (EFS) terms is step 1 of offering EFS to customers on Claude Platform, but some preparation comes before it. The company reviews what getting access to EFS changes, and it reviews what can block EFS for its internal organization. If protected health information (PHI) is part of its customers' traffic, it also plans how to split off the traffic with PHI before accepting.